The `anthropic_federation_issuer` data source in the Anthropic Terraform provider records six read-only audit attributes. Three are timestamps: `created_at`, `updated_at` and `archived_at`. The other three, `created_by_actor_id`, `updated_by_actor_id` and `archived_by_actor_id`, hold the tagged ID of the actor that created, last updated or archived the issuer. A tagged ID is prefixed `user_` or `svac_`.

```hcl
output "created_by" {
  value = data.anthropic_federation_issuer.example.created_by_actor_id
}
```